Lost track of the resource ID of a file mounted earlier in a Claude Managed Agents (beta) session? Listing the session's resources recovers it, since every entry in the result's `.data` carries both an `id` and a `type`. The endpoint is `GET /v1/sessions/{session_id}/resources`, reachable through the CLI command `ant beta:sessions:resources list` or through this Python code:

```python
listed = client.beta.sessions.resources.list(session.id)
for entry in listed.data:
    print(entry.id, entry.type)
```